**Extended context in Claude Code**

Extended context is Claude Code's name for a context window of 1 million tokens. It is intended for long sessions that work with large codebases, and it is available only on models that support it. Some models, such as Fable models and Opus 4.7 and later, run with the 1M window by default, while Opus 4.6 and Sonnet 4.6 reach it only through a `[1m]` variant, and access to that variant depends on the plan.